Anthropic's article "Building effective human-agent teams" says a high degree of transparency has a reward and gives three examples. Agents that can read decisions from team meetings won't suggest tasks or projects that were deprioritized. Agents with access to product specs beyond their own team can recommend patterns that succeeded for others. Agents also read enormous volumes of text far faster than humans do, so they routinely surface relevant work that humans would have missed.